**What does `media_stripped` mean, and how do I design image handling so it never appears?**

It is a Claude API preserved-thinking diagnosis, with kind `blocks_removed` or `blocks_modified`. An image or document in an earlier turn was dropped, downsized or replaced by a placeholder, so the history before a replayed `thinking` block no longer matches. A client media cap is the typical culprit.

Downscale at ingestion, before the image is first sent, and don't resize stored turns. Reserve `file_id` for bytes that would drift. If a cap on user-turn media can't be avoided, strip deterministically down to cap-minus-headroom, meaning some margin below the limit. Every crossing of the cap is still an edit, so that design cannot fully prevent the diagnosis.